**Why the first frame defines a shot in multi-segment Seedance videos**

The QuickDesign skill, published in the anthropics/claude-plugins-community repository on GitHub, includes a reference file named `first-frame-not-camera-motion.md`. It covers prompts for videos assembled from several segments, each generated by a separate call to Seedance R2V. R2V stands for reference-to-video, a capability that the QuickDesign CLI lists under Seedance 2.0. The file's rule is that each segment's prompt should describe the starting framing or composition (wide, medium, close, over-shoulder) and should not describe a camera-motion arc such as a slow zoom-in, a pull-back or a static hold.

The argument begins with how people watch a cut. In a multi-segment UGC (user-generated content) video, the cut is the moment when the viewer's eye lands somewhere new. The eye snaps to wherever frame 1 of the next segment falls, and that frame becomes the new shot. For this reason the file holds that the important thing about a segment is where it starts visually.

Two consequences follow when segments are concatenated. If the opening frame of a new segment has meaningfully different framing, for example a move from medium to close-up, the cut reads as cinematography. The 4-15 seconds of small movement inside the segment are, in the file's word, "decoration", and they do not define the cut.

That movement also needs no request. According to the file, Seedance R2V already supplies natural micro-motion: the subject breathes, turns the head slightly and gestures with the hands, and there is ambient parallax. Prompt design therefore reduces to one choice per segment, which is the starting frame, with the rest left to Seedance.